File contents fetched early in an agent run are often dead weight later: Claude has already processed them and moved on. The same goes for old search results. In a workflow with heavy tool use, the Claude API can remove such results automatically, oldest first, once the context has grown beyond a threshold that the developer configures. The strategy that does this is tool result clearing, `clear_tool_uses_20250919`, one of the beta context editing strategies enabled by the `context-management-2025-06-27` header.